**A copied list of backup models needs a second look**

Models named as retry targets for Claude Opus 5 shouldn't be carried to `claude-fable-5-2` unchecked. Claude Fable 5.2 has a set of permitted targets, and an explicit `fallbacks` list (a beta parameter for re-running declined requests) must stay inside that set. The branching code that reacts to a refusal also deserves review: a handler covering only the values seen from Claude Opus 5 is incomplete, since Claude Fable 5.2 can return additional ones. Write a path for each possible `stop_details.category`.